The Legal plugin for Claude Cowork was built by Anthropic's legal team in an afternoon, with no coding. The team pointed Claude at its actual work product, namely its memos, risk frameworks and policy documents. The resulting plugin is a set of markdown files, and those files tell Claude how Anthropic's legal team thinks about risk, reviews launches and structures advice.